# Lab exercise: flags in, one value out

This exercise practices input and output handling in `ant`, the Claude API's CLI. Agents and sessions are beta resources, so their commands start with `beta:`.

**Task 1. Store a new agent's ID in a shell variable.**

```bash
AGENT_ID=$(ant beta:agents create \
  --name "My Agent" \
  --model '{id: claude-opus-5-6}' \
  --transform id --raw-output)
```

`--transform id` selects a single field from the response with a GJSON path. `--raw-output` then prints that string with no JSON quotes, which makes it fit for assignment.

*Check:* would `--format raw` work in place of `--raw-output`? No. `--raw-output` unquotes strings, like `jq -r`, whereas `--format raw` emits the body's raw JSON bytes and turns off auto-pagination. On list endpoints it also points `--transform` at the pagination envelope rather than at the individual items.

**Task 2. Start a session.** Substitute your own agent ID, version and environment ID:

```bash
ant beta:sessions create \
  --agent '{type: agent, id: agent_011CYm1BLqPXpQRk5khsSXrs, version: 1}' \
  --environment-id env_01595EKxaaTTGwwY3kyXdtbs \
  --title "CLI docs test session"
```

`--environment-id` and `--title` are scalar fields, each mapped straight to a flag. `--agent` is a structured field, written here in the relaxed YAML-like syntax, where keys are unquoted and quotes around strings are optional. Strict JSON is accepted as well.

**Task 3. Upload a report.**

```bash
ant files upload --file ./report.pdf
```

*Check:* why is there no `@` before the path? `--file` is a flag that takes a file path, so a bare path is enough. The quoted `@` form, as in `system: "@./prompts/researcher.txt"`, is for inlining a file's contents into a string-valued field of a stdin document or of a structured flag value.